**Q: I've been asked to set up continuous evals for Claude Code and honestly don't know where to begin. How many test cases, and what do I need in place first?**

A: Anthropic's AI-native SDLC playbook has the platform engineer start by collecting 20 to 50 real tasks from recent work, each with its expected or accepted outcome. Every task is then written as an eval, meaning the prompt plus the checks that define an acceptable result: tests pass, lint is clean, behavior is unchanged, policy is followed.

The playbook lists two prerequisites, a CLAUDE.md file and the feedback loop that lets a session verify its own work. On the infrastructure side, the team needs CI that can run Claude Code non-interactively and an API key with budget for eval runs.